**Q:** Our integration tests for Claude Managed Agents make a fresh agent, a fresh environment and a fresh session for every test case. What ceiling should I plan the suite around?

**A:** Plan around 300 requests per minute for your organization. That is the limit on create endpoints in the Claude Managed Agents beta, and the endpoints that create agents, sessions, and environments all belong to that category. Each of your test cases makes three create requests, so 100 test cases in a minute would use all 300. The limit covers the organization, which means create calls from teammates and other services in the same organization count toward it too. Retrieve, list, and stream calls fall under a different limit of 1,200 requests per minute. Your organization's spend limits and usage-tier rate limits also still apply.